A supplier's original PDF or email does not need to be copied when a bid is stored, since the bid record's `source_ref` already leads back to it. What the Claude for Manufacturing plugin's supplier-quote-request skill keeps for each bid ingested at step 11 is the record described in `shared/contracts/supplier-bid.md`. That record goes on the Open work page, the tracking table's Response cell refers to its location, and the location follows the pattern `sourcing/<event-id>/<supplier-slug>.bid.txt`.